Claude Mythos can find vulnerabilities and draft fixes, Anthropic said in its November 30, 2026 announcement of Claude Mythos 5.2 in AWS GovCloud (US). Anthropic paired that statement with a limit: it takes people who know their systems to verify the model's findings, to decide what matters most and to approve each fix.